**Q: My React Native app keeps getting a 401 from the Zoom Meeting SDK, and sometimes it complains about the signature. Where should I be looking?**

Start with the backend and the app credentials. The fast decision tree in the Meeting SDK React Native runbook, part of Claude's partner-built Zoom plugin, groups 401 errors and signature errors together and names three likely causes. One is a problem with the claims in the signature that your backend generates, the signature being the Meeting SDK JWT. Another is time skew, where clocks disagree. The third is a mismatch in the app credentials, which for a Meeting SDK app are the Client ID and Secret.